A script at a used-bookstore chain makes three read calls that share a path prefix: an activity feed, a set of notices, and a single review item. With a role built from "Get" and "List" wildcards, only the activity feed responds.

These are `/v1/compliance/` routes on Claude Platform on AWS, and their AWS IAM actions do not share a verb. `GET /v1/compliance/activities` maps to `ListComplianceActivities`, which a `List*` wildcard matches. `GET /v1/compliance/review/notices` maps to `RevealAccountComplianceReviewNotices`, and `GET /v1/compliance/review/items/{id}` maps to `RevealAccountComplianceReviewItem`. Names starting with `Reveal` match neither wildcard, so the developer grants these two by name:

```text
aws-external-anthropic:RevealAccountComplianceReviewNotices
aws-external-anthropic:RevealAccountComplianceReviewItem
```

All three calls are CloudTrail Management events, the type for control-plane operations, even though they only read.